Support engineer Aisha gets a ticket: the progress list in her company's app filled up when a user asked for a three-page website, but stayed blank when the same user asked to fix one typo. The app runs the Claude Agent SDK on Claude Opus 4.7.

Both results are expected. Claude Opus 4.7, Claude Sonnet 4.6, Claude Haiku 4.5 and earlier models have the task-tracking tools by default, and other models can be opted in. In a session with these tools, Claude creates todos for most multi-step work, such as:

- complex tasks that require three or more distinct actions
- task lists from the user that mention multiple items
- longer operations that benefit from progress tracking
- explicit requests for todo organization

Claude may skip todos for very short or single-step requests, such as the typo fix. A user who wants the list can ask for it with wording such as "track progress with todos".